**Q: I restarted Claude Desktop after adding the Filesystem Server. How can I see whether it loaded and which tools I now have?**

The tools of the Filesystem Server, a local Model Context Protocol (MCP) server, are shown through the connector list in Claude Desktop:

1. Click the "Add files, connectors, and more /" indicator in the bottom-left corner of the conversation input box.
2. Move the mouse over "Connectors".
3. Click "Manage connectors".
4. Select "filesystem" from the connector list.

Selecting it displays the server's available tools. The entry reads "filesystem" because that is the friendly name given to the server in `claude_desktop_config.json`.